During a roof survey, a drone-inspection agent on Claude Sonnet 5.6 receives image-analysis output from its tools. When damage appears, the code asks for deeper reasoning straight after that output, yet the next step seems to run at the old level.

The agent uses the Claude API's per-message effort (beta `mid-conversation-output-config-2026-07-01`, subject to platform support):

```json
{"role": "system", "content": [], "output_config": {"effort": ...}}
```

This effort-only system message governs later turns. When it comes after a turn made up only of `tool_result` blocks, the change is held until the next user turn that brings new input, so the delay is expected behavior. On its own the message is accepted at any position in `messages`. The right practice is still to add it after everything already sent and keep it in place on subsequent requests, without moving it earlier to force the change.